**Reporting an artifact invitation from a different address**

"Didn't expect this? Report this invitation," on the invitation page for a Claude artifact, behaves differently when you're signed in with an address other than the one that was invited. In that case the invitation page is where you file the report. The sender's invitations to the account you're currently using are blocked, but this particular invitation isn't declined, so it can still be accepted. To decline it as well, sign in with the invited address before reporting. Email invitations are a beta feature.